A local journalist's tool fetches council meeting minutes. Its serializer writes every list field even when empty, so quiet steps go out with a blank change list, and tiny files that finish instantly are logged as both begun and done. Requests keep failing.

For the browser use tool (`browser_toolset_20260801`), "nothing happened" is expressed by leaving things out. The result omits `state_changes`, or the entire `browser_state` block that describes tabs and events; `"state_changes": []` earns an `invalid_request_error` from the Claude API. Tab-management results are the exception to dropping the block, since a successful one always needs it.

Downloads have two more rules. One block may hold only one entry per `download_id`, so a file that starts and finishes within a single call is reported as `download_completed` alone. And each entry carries only fields its `type` declares: `download_started` takes `download_id` and `url`, so adding `size_bytes` there is rejected.